Two choices make an edit by Claude recoverable: copy the file before the edit happens, and store that copy somewhere Claude has no ability to edit. Important and production code need this above all. Together these choices form the backup system that an application should implement when it gives Claude the text editor tool, named `str_replace_based_edit_tool` in the Claude API, which has access to the local filesystem.